**When the Developer menu is missing in Claude Desktop**

After Claude Desktop starts on an applied third-party inference configuration, the **Developer** menu may be absent. The fix is to repeat **Help → Troubleshooting → Enable Developer Mode**, which restores the menu and remains on from then. **Developer → Configure Third-Party Inference…** then opens the in-app configuration window again. A configuration can also hide both the menu and the **Enable Developer Mode** item, which leaves nothing to click. The setting responsible is `developerModeEnabled` with the value `false`.